An engineer at a university library is writing a handover document for the catalog search tools that staff use through Claude. She has covered the short-lived credentials and wonders whether anything longer-lived will surprise her successor years from now.

One item belongs on that list. An MCP tunnel in Claude Enterprise has a certificate authority (CA), which signs the server certificate that identifies the library's proxy to Anthropic. If the setup component of the tunnel stack created the CA, its lifetime is 5 years. Requests fail when it expires.

Replacing the CA takes a new setup token, the credential that lets the setup component add, view, and revoke the tunnel's CAs. An Owner (Owner or Primary Owner) creates that token in claude.ai. Her handover note should give the CA's expiry date and tell the successor to request a fresh setup token from an Owner before replacing it.